**`compaction_control=` and `CompactionControl`**

`compaction_control=` was an argument of `client.beta.messages.tool_runner()` in the `0.x` Anthropic Python SDK, and `CompactionControl` was the dict that went with it. Together they enabled client-side compaction, meaning the conversation was summarised through an extra round-trip from the client. Version 1 removed both. Server-side compaction, configured through `context_management`, takes over that job and performs the summarisation inside the API.

```python
# 0.x only; removed in v1
runner = client.beta.messages.tool_runner(
    ...,
    compaction_control={"enabled": True, "context_token_threshold": 100_000},
)
```